The built-in browser in Claude Cowork and the Claude in Chrome extension carry the same warning. Anthropic strongly advises against using either one to manage or take actions involving sensitive information. Examples of such information are financial accounts, medical information and other people's personal data. The built-in browser is the one inside the Claude Desktop app, and Claude in Chrome works in the user's own Chrome browser; the advice doesn't change with the choice between them.